`AgentCreateParams` is the Anthropic Java SDK builder that describes an agent in Claude Managed Agents (beta), and the agent object is where the model, the system prompt and the tools are configured. The model goes in `.model(...)`, the system prompt in `.system(...)`, and tools are attached with `.addTool(...)`.

```java
var agent = client.beta().agents().create(AgentCreateParams.builder()
    .name("Coding Assistant")
    .model(BetaManagedAgentsModel.of("claude-opus-5-6"))
    .system("You are a helpful coding assistant.")
    .build());
```

A session can replace these settings for itself alone, by using the `agent_with_overrides` form of its `agent` field.